**Q: My parser for `anthropic_access` events crashes on a missing `workspace_uuid`. Isn't it always sent?**

No. On Access Transparency's `anthropic_access` activities in the Compliance API Activity Feed, `workspace_uuid` is present when the access was scoped to a workspace and absent otherwise. Four fields say where the content belongs:

- `organization_id`: the organization as a tagged ID (`org_...`)
- `organization_uuid`: the organization in UUID format
- `workspace_id`: the workspace, as a string or null
- `workspace_uuid`: the workspace in UUID format, sometimes absent

One caution applies if you verify events against the transparency log (beta), your organization's append-only, signed record of these events. `workspace_uuid` is not one of the log's leaf fields, so an inclusion proof does not cover it.